**I want to feed Claude Opus 5 a pile of chart images plus a very long text export. What goes in, what comes out, and how big can it get?**

Both kinds of material are valid input: Claude Opus 5 accepts text and images. Its output is text only, so it can write about your charts but won't return an image. The context window is 1M tokens. On the current tokenizer, introduced with Claude Opus 4.7, 1M tokens corresponds to roughly 555k words or 2.5M Unicode characters. If you know the character count of your export, compare it with the 2.5M figure for a first estimate, remembering that these conversions are approximate.